Take a change that already has a verdict of kept, dropped or can't tell in the options table of a Claude API latency search, but that has not yet met the eval on which the search weighs its changes. Its diff carries the tag "quality not checked". The rule is the same for all three verdicts, so a dropped change and a kept one are treated alike. Once the change has met the eval, the tag becomes "measured".